The `.env` entry `CMA_SANDBOX_WORKSPACE_KEEP` sets how long a session's `/workspace` volume may stay idle in self-hosted Claude Managed Agents on Docker Compose. Its default is 7 days. A volume past that limit can be deleted by a check that runs hourly or at a restart. The entry is specific to Docker Compose, since Kubernetes deployments use `dispatcher.retentionDays` instead.